Iterating on a project, extending it, or building something new is what Claude Code is used for after a user has explored the pre-made projects on an M5Stack Cardputer. Exploration itself comes after those projects have been flashed onto the device by following the on-screen prompts. Together, exploring and then building further form the fifth and last step in the instructions for the Code w/ Claude 2026 Makers Station.